A support manager runs several automated phone agents on Vapi. This morning she needs a new line, wants to try out a change before making it, and has to report how slow the slowest responses have been. Composer, Vapi's Claude-powered assistant, covers these jobs in a chat thread, because its catalog of 100+ tools reaches beyond agent setup. It can provision a new phone number and run a simulation against a proposed change. It can also compute fleet-wide metrics such as p95 latency, the 95th-percentile delay across her agents. In the same kind of thread, Composer can analyze a transcript or search the web to fill in missing prompt details. Any action that mutates state comes with an approve/deny flow.